# Getting the Zoom Apps SDK to Start

Anthropic's knowledge-work-plugins repository on GitHub holds a partner-built Zoom plugin for Claude at `partner-built/zoom-plugin`. Its zoom-apps-sdk skill includes a "Common Issues" page of quick diagnostics for Zoom Apps SDK problems, made up of a diagnostic table, a list of SDK error codes, a diagnostic workflow and runtime debug checks. Several entries concern the first moments of an app's life, when the SDK is loaded and configured.

Loading comes first. The console message `zoomSdk is not defined` means that the SDK script never loaded, and the page needs this tag:

```html
<script src="https://appssdk.zoom.us/sdk.js"></script>
```

A different message, `SyntaxError: redeclaration of non-configurable global property`, appears when the app's own code declares `let zoomSdk`. The remedy is to pick another variable name and read the global:

```javascript
let sdk = window.zoomSdk
```

Configuration comes next. `config()` has to run before any other SDK method, and an app that skips it receives the error code `NOT_CONFIGURED`.

The `config()` call can itself go wrong in three ways. It throws an error when the app is not running in the Zoom client. That is expected in an ordinary browser, so the guide advises wrapping the call in try/catch and showing a browser fallback UI. When the call fails inside Zoom, the thing to check is whether the capabilities match the scopes. When it hangs forever, the SDK is not initialized, and the guide recommends a 3-second timeout fallback.